Every `tool_result` block returned to Claude carries a `tool_use_id`, and in Go that value is read from `block.ID` on the tool call block. The block also needs the tool's output and a boolean error flag, which is `false` in the successful case below. Rather than assembling the `ContentBlockParamUnion` field by field, code using the Claude Go SDK passes these three values to `anthropic.NewToolResultBlock`.

```go
result := fmt.Sprintf("%d", 2+3)
resultBlock := anthropic.NewToolResultBlock(block.ID, result, false)
```